**Doesn't the middleware remember the fallback model by itself?**

*I registered the refusal fallback middleware on my Claude client and assumed it would stick with the backup model. Instead each request tries my original model first, and there's a warning in the log.*

The memory lives in a separate object, `BetaFallbackState`, which records the position of the fallback entry that took over. With no state, the client-side refusal fallback middleware (beta) starts every request at the model that you requested. The Python, TypeScript, C#, Java, PHP, and Ruby SDKs log one warning when the state is missing. Go logs no such warning, so a quiet log there doesn't confirm that a state was passed. Share one state across a conversation's requests to have them start at the entry that took over.